After a model switch, a Claude Managed Agents (beta) agent may run at a different effort level than before. Take an agent stored as `{"id": "claude-opus-5-5", "effort": "max"}`. Updating it with `{"id": "claude-opus-5-6"}` puts it at the new model's default effort, while updating it with `{"id": "claude-opus-5-5"}` leaves it at `max`. This is the single exception to whole-object replacement of `model`: the `effort` field survives omission only while the `id` is unchanged. To carry a level across models, state `effort` in the update.